Lucía, a travel agent, spotted a free usage refill in Claude and decided to save it for the holiday booking rush several weeks away. She has written herself a sticky note but has no idea whether the offer will last that long.

The refill is a Claude limit reset, given occasionally to eligible plans, and it may not keep. An unused reset runs out on the day and time printed on the offer. When a reset carries an expiry, Claude displays that date in Settings > Usage, at claude.ai/settings/usage. Lucía should open that page and compare the date with her busy period. If the reset would lapse first, she can redeem it earlier, since she doesn't have to reach a limit before clicking "Reset for free." After the listed time passes, an unused reset has expired.